A job board needs to check each new posting for scams before it goes live. The developer has written the instructions, the category list and a JSON reply format, but is unsure how to package them into a request or which model to name.

Anthropic's Python SDK examples for content moderation put the whole assessment prompt into a single user message:

```python
client = anthropic.Anthropic()

response = client.messages.create(
    model="claude-haiku-4-5-20251001",
    max_tokens=200,
    messages=[{"role": "user", "content": assessment_prompt}],
)
```

The variable `assessment_prompt` is one string holding the task, the posting to evaluate, the unsafe categories and the output format. The `messages` list therefore has just one entry, with the role `user`. The model `claude-haiku-4-5-20251001` is a Haiku model, chosen for lower costs, and `max_tokens` is set to 200. Both the yes-or-no example and the risk-level example make this same call, so the job board can use it with either prompt.